The data layer that feeds an agent, rather than the agent, turned out to be the real unlock, according to one executive who committed fully to Claude Code sub-agents for a 30-day stretch. That conclusion is Kenta Yamamoto's own, drawn from his experience; Yamamoto is Chief Innovation Officer and Co-Founder at primeNumber.